**Tenant Restrictions: network-level access control for Claude**

Tenant Restrictions are a feature that lets IT administrators control which Claude organizations can be reached from a corporate network. Once the control is in place, a person on that network can use only approved organizational accounts, and personal accounts are blocked. Members of Enterprise plans and of Console organizations can use the feature, and it extends to artifacts, including Claude Docs.

Enforcement is shared between two parties. The organization's network proxy adds an HTTP header to requests bound for Claude, and that header carries the list of allowed organizations. Anthropic validates the header and refuses access from any organization missing from the list.

Four authentication methods are supported:

- Web access through claude.ai
- Desktop and app access
- API key authentication
- OAuth token authentication

The check therefore applies to an employee who opens claude.ai in a browser, to one who uses the desktop app, and to a developer whose script sends an API key or an OAuth token.

The security benefits fall into four groups. For data loss prevention, the feature blocks personal account usage from corporate networks. For compliance, it helps enforce data residency and access policies. For shadow IT control, it prevents unauthorized use of Claude. For auditing, it provides an audit trail with complete visibility into access attempts.